**Injecting one particular key into a Ruby client**

Sometimes a Ruby program has to supply a specific Anthropic API key itself instead of letting the SDK resolve credentials from the environment. That situation is the only one that calls for an explicit key in the Anthropic Ruby SDK, whether the client is used for Claude Managed Agents or other calls. The key goes into the constructor through the `api_key:` keyword:

```ruby
client = Anthropic::Client.new(api_key: "your-api-key")
```

When no particular key has to be injected, leave the argument off and call `Anthropic::Client.new` alone.